**New staff keep asking which login to pick**

Samir, an IT administrator, is rolling out Claude Code to forty engineers. His help queue fills with the same question: the program shows a screen of login choices, and people do not know which one the company uses. His workaround is a screenshot with a red circle on it.

The `forceLoginMethod` setting fits this case. Claude Code 1.0.32, released on June 24, 2025, added it to bypass the login selection screen. With the setting in place, an engineer is not shown that choice, and the screenshot becomes unnecessary.

The setting did not exist before 1.0.32. Samir has each engineer run this command to confirm that the installation is recent enough:

```
claude --version
```